To help a below-level student think without giving away the answer, Claude has five kinds of support to choose from when differentiating a math lesson. It can simplify the task if a transfer step leads explicitly back to the original problem. It can supply a vocabulary word bank, as long as the bank is not used for picking the answer. Concrete or manipulative prompts that bridge to abstract work, visual organizers fitted to the concept, and sentence supports with blanks to complete are the other three. Rule R4 of the math reference in Anthropic's `k12-lesson-differentiation` skill lists these as acceptable scaffolds.